A language migration needs an exit condition, and under Anthropic's Claude Code Migration Kit that requires a check that can exercise the original code and the ported code alike through their public surface. Some projects already have one: a test suite that works at the public surface, or one written in a third language, qualifies and is kept for Step 6 (match behavior). The `code-migration` skill calls this check the judge and forbids beginning Step 1 until it exists.